**Does the Excel Skill go in `tools`?**

*I figured a Skill is a kind of tool, so I expected to add `xlsx` to the tools list. Where does it belong if I want a spreadsheet back?*

Agent Skills go in the `container` parameter of the Claude Messages API request. The `tools` array holds the code execution tool, which Skills require. Both have to be present. With the Anthropic Python SDK and `claude-opus-5-6`:

```python
response = client.messages.create(
    model="claude-opus-5-6",
    max_tokens=4096,
    container={"skills": [{"type": "anthropic", "skill_id": "xlsx", "version": "latest"}]},
    messages=[{"role": "user", "content": "Create an Excel file tracking team expenses"}],
    tools=[{"type": "code_execution_20250825", "name": "code_execution"}],
)
```

The type `anthropic` marks a pre-built Skill, and `xlsx` is the Excel Skill's ID. Download the resulting spreadsheet with the Files API.